# Troubleshooting: A SPIFFE Workload Cannot Authenticate to the Claude API

**Situation:** a workload with a SPIFFE identity, issued by SPIRE or another SPIFFE implementation, fails to authenticate through Anthropic's Workload Identity Federation (WIF). Work through these checks against WIF's requirements.

**1. Is the credential the right type?** WIF takes only JWT-SVIDs, which are ordinary signed JSON Web Tokens. An X.509-SVID is not accepted, so the workload must have JWT-SVIDs available.

**2. Are `iss` and `iat` present?** Anthropic requires both claims, yet the JWT-SVID spec makes neither mandatory. SPIRE fills in `iat` on its own, and it fills `iss` from the `jwt_issuer` server setting. On another implementation, configure both claims.

**3. Does `iss` equal the registered issuer?** Compare the token's `iss` with the `issuer_url` of the federation issuer that you registered with Anthropic. The two values must be the same. In `discovery` mode, where Anthropic reads an OIDC discovery document, that value is the discovery endpoint's public URL, for example `https://oidc-discovery.prod.example.com`.

**4. Was the token fetched with the correct audience?** The value is always `https://api.anthropic.com`. Look for it wherever the audience is set:

- spiffe-helper's `jwt_audience`
- the Workload API `FetchJWTSVID` call
- the federation rule's `audience` matcher

**5. Is the discovery endpoint running and public?** On SPIRE, discovery-mode federation depends on the OIDC Discovery Provider being deployed and reachable over public HTTPS. A default SPIRE install lacks this provider. If nobody added it as its own service next to SPIRE Server, deploy it.